**Found a tutorial snippet with `"type": "bash_20241022"`. Can I just point it at `claude-opus-5-6`?**

That pairing won't work. `bash_20241022` is the older version of Claude's bash tool, and the only model it works with is the October 2024 Claude Sonnet 3.5, which is retired. It carries two further conditions: each request that uses it needs the header `anthropic-beta: computer-use-2024-10-22`, and the SDK offers it only through its beta namespace.

For `claude-opus-5-6` or any other current Claude model, switch the tool definition to the current version, which needs no beta header:

```json
{"type": "bash_20250124", "name": "bash"}
```

New integrations on the Claude API should start from `bash_20250124`.